How much a Claude API request pays to reuse an already cached prompt prefix depends on the model it calls. Relative to the input price, the charge is 0.025x on Claude Fable 5.2 and Claude Fable 5.1, double that (0.05x) on Claude Sonnet 5.5 and Claude Opus 5.5, and 0.1x on Claude Haiku 5.5. One tenth of input is the ceiling. This model-specific multiplier is the prompt cache read rate.